Before any proposed TRES Finance rollup rule reaches the user, it has to be validated, and that validation cannot be skipped. Claude gets the review checks by making a single Skill tool call to `tres-rollup-review`. Nothing is passed in the call, because the candidates are already in Claude's context and the checks load into that same context instead of running in another agent. This mandatory gate is Step 2.5 of tres-rollup-rules, a skill in the TRES Finance plugin for Claude Code.